# True or false: four claims about Inference hooks file checks

Each claim concerns Inference hooks, which let a Claude Enterprise organization's AI security server allow or deny what members send to Claude. File checks, in beta, send that server a file frame for each covered upload, including an answer about Microsoft Purview sensitivity labels in `file.sensitivity_labels.type`.

**"A label rule works without turning on Send file content."**
True. The server can reach a verdict from labels alone, and **Send file content** stays at its default of off, which leaves the file's bytes and text out of the file frame. Other frames aren't covered by that setting: prompt frames can still carry text from an allowed file.

**"If the answer is `found` and no `label_id` matches a blocked GUID, the file has no blocked label."**
False. The `labels` list may be incomplete, or even empty, so a missing match doesn't establish that the file is free of the organization's labels. When `labels` is empty, the server should apply its policy for unlabeled files.

**"Denying `unreadable` keeps out all encrypted files."**
False. `unreadable` means that a file can hold a label but Anthropic couldn't read one, and some encrypted files get a different answer. An encrypted ZIP file normally produces `not_applicable`. A PDF that opens without a password normally produces `found`.

**"Nothing is ever refused in shadow mode."**
False, narrowly. Shadow mode collects verdicts without blocking on them. With **Validate tool calls** on, the server receives tool call frames and every tool call goes unblocked. With **Check files** on, however, a few files are still refused, such as when Anthropic can't read the organization's settings.